**Agent loop, file tools, web fetch, and connector client: where they run**

In Claude Desktop on Claude for Government, four components run in the Claude Desktop application on the user's device: the agent loop, the built-in file tools, web fetch, and the connector client. They are not inside the sandbox, which is a dedicated local virtual machine. The sandbox runs the shell commands and model-written code that come from Chat and Cowork.